Midway through a rollback, a textile mill's pattern-grading agents have a server again but nowhere to run commands. The mill uses self-hosted Claude Managed Agents on Kubernetes with one environment per product line.

The missing piece is the sandboxes. Start any workers that you stopped. Then, from the top directory of the old release's archive, deploy the sandbox chart, which restarts the dispatcher:

```bash
helm upgrade cma kubernetes/chart --namespace cma -f cma-values.yaml --wait
```

One run covers one environment. Repeat it for every environment, using that environment's own Helm release name, namespace, and sandbox values file in place of `cma`, `cma`, and `cma-values.yaml`.

This step permanently deletes the `/workspace` files of sessions created since the backup, even with idle cleanup off, so copy out anything worth keeping first. If the old release is earlier than 0.16.0, use its earlier service and command names.